The financial-statements skill in Anthropic's finance plugin carries a GAAP reference for the income statement (ASC 220 / IAS 1) that describes two ways to classify expenses. Classification by nature uses categories such as materials, labor and depreciation. Classification by function uses COGS, R&D, S&M and G&A (cost of goods sold, research and development, sales and marketing, general and administrative), and the skill says this is more common for US companies. If function is chosen, depreciation, amortization and employee benefit costs are disclosed by nature in the notes.